**Which Claude Code variables hide the command for buying more usage and the /upgrade command?**

The command for buying more is `/usage-credits`, which lets users purchase additional usage beyond rate limits. You hide it by setting `DISABLE_EXTRA_USAGE_COMMAND` to `1`; the variable's name says "extra usage" even though the command is called `/usage-credits`. The `/upgrade` command has a separate variable, `DISABLE_UPGRADE_COMMAND`, also set to `1`. On macOS, Linux or WSL, this hides both for the current terminal session:

```bash
export DISABLE_EXTRA_USAGE_COMMAND=1
export DISABLE_UPGRADE_COMMAND=1
claude
```

For a lasting setup, place the two variables under the `env` key of a `settings.json` file, where they apply every time `claude` runs.